Guessing by timestamp was how a bike-share operator's developer tried to tell dock-availability requests from repair-queue requests, since both internal MCP servers logged through the same proxy. With a Claude Enterprise MCP tunnel on Docker Compose, the log of that proxy, `mcp-proxy`, has a field for this: `request_host`.

Each MCP server has its own custom connector, whose URL joins the route name, the tunnel domain and the server's path. For `https://docs.abc123.tunnel.anthropic.com/mcp`, the hostname is `docs.abc123.tunnel.anthropic.com`. Within 2 minutes of a member asking Claude to use one of a connector's tools, run:

```bash
docker compose logs --since 2m mcp-proxy | grep "request completed"
```

The entry to read is the one whose `request_host` holds that connector's hostname. Its `status` tells the outcome, and `200` or `202` at the time of the request means the tunnel works.